**From one session's peak to a shared ceiling in self-hosted Claude Code**

Suppose a measured Claude Code session tops out at 300 processes and threads, and four sessions draw on the same allowance. Their combined need is 300 times four, or 1,200. Choosing 2,400 gives headroom for builds that require double. That method, one session's measured need multiplied by the count of sessions sharing the allowance with room left over, is how an operator sizes the process and thread limit for runners in a self-hosted environment (public beta, Team and Enterprise plans).